**Where do I submit our answer when Anthropic's automated review flags possible misuse by a customer?**

*We run Enterprise Frontier Safeguards on Claude Models on Google Cloud (Google managed), and I'm looking for a form or endpoint.*

You answer with a file in your bucket. Under Enterprise Frontier Safeguards (EFS, in beta), a finding of possible misuse arrives as a Safety Case in `gs://YOUR_BUCKET/review-cases/`. Investigate it, then save a response file in that same bucket:

```
gs://YOUR_BUCKET/review-responses/CASE_ID.json
```

Replace `CASE_ID` with the Safety Case's `id`. The deadline is 7 calendar days, so weekends count, and Anthropic may take action if you don't respond in that time.